**Q: First week with Claude in .NET. What's the smallest setup where the SDK executes my function whenever Claude asks for it?**

Use the C# SDK's tool runner, a beta helper that manages the request/response cycle. Each tool is a `BetaRunnableTool` holding a `Name`, a `Definition` (a `BetaTool` with `Name`, `Description` and `InputSchema`), and a `Run` delegate that takes its arguments from `toolUse.Input`.

```csharp
var client = new AnthropicClient();

var getWeatherTool = new BetaRunnableTool
{
    Name = "get_weather",
    Definition = new BetaTool
    {
        Name = "get_weather",
        Description = "Get the current weather in a given location.",
        InputSchema = new InputSchema
        {
            Properties = new Dictionary<string, JsonElement>
            {
                ["location"] = JsonSerializer.SerializeToElement(new { type = "string" }),
            },
            Required = ["location"],
        },
    },
    Run = async (toolUse, cancellationToken) =>
        await CallExternalWeatherService(
            toolUse.Input["location"].GetString()!,
            cancellationToken
        ),
};

var runner = client.Beta.Messages.ToolRunner(
    new MessageCreateParams
    {
        Model = Model.ClaudeOpus5_6,
        MaxTokens = 1024,
        Messages = [new BetaUserMessageParam { Content = "What's the weather in San Francisco?" }],
    },
    [getWeatherTool]
);

Console.WriteLine(await runner.RunUntilDoneAsync());
```

`CallExternalWeatherService` stands for your own code. `RunUntilDoneAsync()` drives the loop to its end.